**Do I need to re-poll Access Transparency events to pick up a leaf index that gets attached later?**

Not for events recorded once your transparency log (beta) exists and while your organization is enrolled. Under those conditions, every Access Transparency event is appended to the log before the Compliance API Activity Feed serves it, so it arrives with `transparency_log_leaf_index`, its position in the log.

If a fault stops the feed from obtaining the index, the feed holds the event back instead of serving it without one. What you would see is a delay. The event is not lost: it is already in the log, and it appears on the feed, index included, once the fault is remediated.